`agent.custom_tool_use` is the Claude Managed Agents (beta) event for a custom tool call that your client answers. During a workflow run, which executes an agent-written program whose agents work in their own session threads, answer each of these events on arrival. The reason is that one of the run's threads can be waiting on your client while the session as a whole still shows `running`.